**Everything is pinned, yet a person still has to look**

Chiara, a freelance developer, fixed her MCP server's package to one exact version and expected her plugin to pass through the Claude plugin directory's checks untouched. It was held for a reviewer instead, with the finding **Runs a pinned npx or uvx package**.

Some choices are held even when a plugin meets every other check, and running a package from a registry is one of them. A launcher is a command that downloads a package and runs it, such as `npx`. The hold applies when a launcher runs a package pinned to an exact version, as in `npx -y <package>@1.2.3`, and when `uv run` uses `--locked` or `--frozen`. The reason is that the package's own dependencies resolve at install time.

If Chiara bundles the package's code into the plugin, this finding no longer applies, though another reviewer hold still can.